Inscribe uses Claude to power its AI Risk Agents, which automate fraud detection and risk assessment for financial services. In client examples cited by Anthropic's guide "Building effective AI agents," the agents reduce fraud review time by 20x, from 30 minutes to 90 seconds, while increasing output by 70x. Inscribe is the company featured in the guide's vertical spotlight on financial services.